The owner of a small freight brokerage has never written a line of code and assumes building custom tools is out of reach for someone like her.

Lina Ochman of Anthropic drew the opposite conclusion from the Claude SMB Tour, Anthropic's free workshops for small business owners. Her first lesson, published September 10, 2026, was that AI levels the playing field for non-technical entrepreneurs and their employees. Eighty percent of registrants ran companies with 5 to 50 employees, and the industries skewed toward the physical economy: construction, manufacturing, logistics, trades and the professional services firms that serve them. Ochman said the pattern that surprised her most was how many owners and operators with no software background were using AI to build tools for their own pain points. One attendee had built a 100-person cleaning company on paper schedules and came with his daughter to automate scheduling.